An office manager at a dental group onboards several new receptionists each month. She wants a small internal app that gives each hire a desk number and the right calling plan without clicking through admin screens. Her developer needs to know which Zoom permission to request.

The Zoom plugin for Claude, kept at `partner-built/zoom-plugin` in the `anthropics/knowledge-work-plugins` repository, answers this in its oauth skill's classic OAuth scopes reference. An OAuth scope is a named permission that an app requests. The reference describes `phone:write:admin` as "View and manage all users' phone information." Its associated APIs include Assign a phone number to a user, Update user's calling plan, Update a user's profile settings and Update multiple users' properties in batch. Post SMS message, Upload fax file and Delete a user's call history are listed under the same scope.